**The `/config` command in Claude Code**

`/config` opens a menu inside Claude Code's terminal interface. Its **Config** tab lists a short set of personal options, including theme, editor mode and verbose output. The list does not contain every settings key. Selecting an option changes it, and Claude Code saves the new value for you. The command also accepts a `key=value` argument, which sets one option without opening the menu:

```
/config verbose=true
```